# Code review: an MCP tool with one long step (MCP Python SDK)

The submitted tool starts a single 12-minute installation on a company's tablets and waits for it. Claude Code will reach the server over HTTP, where it ends a call after five minutes without a result or a progress update (a short message saying how far along the tool is).

```python
import time

@mcp.tool()
def install_on_tablets(version: str) -> str:
    start_install(version)
    while not install_finished():
        time.sleep(30)
    return "All 12 tablets have the new version."
```

**Comment 1: use `async def`.** That form lets a tool send updates while its function is still running.

**Comment 2: add a `Context` parameter.** It gives the tool a way to report. Any parameter name works as long as the type is `Context`, and the SDK fills it in, so Claude supplies only `version`.

**Comment 3: report during the wait.** This job has no small parts to count, so send an update every 30 seconds. Elapsed seconds suit `report_progress`, whose argument may be an integer or a decimal but must increase on every call.

**Comment 4: cap the wait.** If the installation never finishes, the tool would keep reporting and Claude Code could wait for hours.

The revision makes the project's own helper functions asynchronous and uses 20 minutes as the team's chosen cap:

```python
import asyncio
from mcp.server.mcpserver import Context

@mcp.tool()
async def install_on_tablets(version: str, ctx: Context) -> str:
    """Install a software version on all 12 tablets."""
    await start_install(version)
    seconds = 0
    while not await install_finished():
        if seconds >= 1200:
            return "The installation did not finish within 20 minutes."
        await asyncio.sleep(30)
        seconds += 30
        await ctx.report_progress(seconds)
    return "All 12 tablets have the new version."
```